Summaries produced by server-side compaction on the Claude API travel out in the API response and come back in with the client's next request, a stateless round trip. The summary sits in a `compaction` block that the client appends to its message history. The feature that behaves this way, threshold compaction (beta), which condenses older context at a token threshold, is eligible for zero data retention (ZDR). The exception to keep in mind is that Covered Models are subject to restrictions.